Every source consulted for the company research document is listed at its end, grouped by source type and given with dates and URLs, under the heading Data Sources. Earlier in the same document, one section explains how the total addressable market (TAM) was sized and by what method, then treats growth projections, the serviceable market, the share opportunity and the penetration strategy. That section is Market Opportunity, and both are specified by Task 1 of the initiating-coverage skill in Anthropic's financial-services GitHub repository.